**Q: I set `CLAUDE_CODE_AUTO_COMPACT_WINDOW` for Claude Code, and one subagent needs more room. I can just give that subagent a bigger `autoCompactWindow`, right?**

No, that direction doesn't work. Compaction replaces a conversation with a summary, and both settings concern the window for automatic compaction. Since Claude Code 2.1.312, a subagent's `autoCompactWindow` can lower the window set by `CLAUDE_CODE_AUTO_COMPACT_WINDOW`, but it still never raises that window. A larger value on the subagent therefore gives it no extra room. What changed in 2.1.312 is the smaller case: before that release, the subagent's `autoCompactWindow` had no effect on the window set by the variable, and now a lower value takes effect.